**Q: Months ago I could read a `clls_` session through the Compliance API. Same ID and same key today, and both endpoints 404. Do these expire?**

They can age out. A `clls_` ID identifies a local session, one that ran on a user's machine. Once all of its activity is older than the retention period that applies to the organization that ran it, `GET /v1/compliance/apps/sessions/local/{session_id}` and `GET /v1/compliance/apps/sessions/local/{session_id}/messages` both return 404 `Local session not found.`

Retention is not the only cause of that message, which also covers a session in an organization your key cannot read. Look for the ID in `GET /v1/compliance/apps/sessions/local`. If the session is no longer listed, its transcript is not retrievable, and you should remove the ID from your queue.